**Code review: canceling a Message Batch on Claude Platform on AWS**

A teammate submitted this command to cancel a Message Batch (a group of requests sent through the Message Batches API) that runs on Claude Platform on AWS:

```bash
curl https://api.anthropic.com/v1/messages/batches/$MESSAGE_BATCH_ID/cancel \
    -X POST \
    -H "Authorization: Bearer $ANTHROPIC_API_KEY"
```

**Comment 1, host and credentials.** This uses the host and bearer key of the direct Claude API. The AWS form goes to a regional host and signs the request with AWS SigV4, using an access key pair and a session token:

```bash
curl https://aws-external-anthropic.$AWS_REGION.api.aws/v1/messages/batches/$MESSAGE_BATCH_ID/cancel \
    -X POST \
    -H 'anthropic-version: 2026-10-21' \
    --aws-sigv4 "aws:amz:$AWS_REGION:aws-external-anthropic" \
    --user "$AWS_ACCESS_KEY_ID:$AWS_SECRET_ACCESS_KEY" \
    -H "x-amz-security-token: $AWS_SESSION_TOKEN" \
    -H "anthropic-workspace-id: $ANTHROPIC_AWS_WORKSPACE_ID"
```

**Comment 2, headers.** The beta cancel endpoint accepts `anthropic-version` (string), `anthropic-beta` (array of AnthropicBeta values) and `anthropic-workspace-id` (string), each of them optional. The revised command sends the version and the workspace ID and leaves out `anthropic-beta`.

**Comment 3, timing.** The pull request says the script must run right after the batch is created. That restriction is unnecessary, because a batch can be canceled at any point until its processing ends.

**Comment 4, errors.** Nothing in the script inspects failures. Please log `error.details.error_code` from the response body. For this endpoint, the value can be `organization_on_hold` or `claude_code_key_creator_not_member`, each sent with HTTP status 400. The general HTTP errors that apply to every method can occur as well, so add a fallback branch.